A veterinary clinic's reminder-writing service calls the Claude API, and the company has chosen Okta as its machine identity provider. The developer searches the server for a mounted token file or a local metadata address and finds neither.

Nothing is broken. Claude Platform's Workload Identity Federation (WIF) exchanges a signed JSON Web Token (JWT) from an identity provider for a short-lived Anthropic access token. Platform-native providers (AWS, Google Cloud, Kubernetes) place a token inside the workload's runtime, through a projected file or a local metadata endpoint. Okta does neither.

With Okta, the service takes two steps in its own code. First, it calls Okta's token endpoint, `/v1/token` under the custom authorization server's issuer URL, to obtain a JWT. Second, it passes that JWT to the Anthropic SDK as the identity token, through `identity_token_provider` in Python.